Resistance, inconsistent results and difficulty demonstrating value are what teams encounter when they rush an agentic coding deployment without proper planning, by Anthropic's account. A thoughtful deployment has a different outcome, with meaningful improvements in both development velocity and engineer satisfaction. Anthropic draws this comparison between struggling and successful implementations in its article titled "How to scale agentic coding across your engineering organization."